Whether the whole organization or only a chosen set of people should reach a new Claude project is decided at creation, on Team and Enterprise plans. If every member of the organization should be able to view and use it, the visibility option to pick is Public. If only people you invite should have that access, pick Private. The choice exists for classic projects, in organizations where admins haven't disabled public projects or project sharing.